**Q: The server behind one of our connectors added new tools after I configured it in Claude for Government. Are those blocked until I review them?**

They aren't blocked. Any tool that isn't listed in the connector's **Tool policy**, including one the server adds later, has no rule from your organization. When Claude uses such a tool, the user's own choices decide whether it asks first.

Two related details matter for administrator-added connectors with widgets. A tool carrying the **Widget tool** badge is treated as not listed while it is switched on, so the rule of approval on every use doesn't apply to it. A connector's widgets can also use unlisted tools without asking the user. A tool is blocked when it is switched off under **Tool policy**.